The return value of `$next` in Anthropic PHP SDK middleware is a response for every HTTP status, 4xx and 5xx included. `$next` is the closure that continues the chain and sends the request. Your middleware may inspect or replace the response, as the SDK throws its typed exceptions only after the whole chain returns. Reading the body carries an obligation: rewind it, or hand back a new one so the SDK can decode it. A streaming body can't be rewound and must stay unread.

```php
// after reading a non-streaming body; $newBody is a new body you built
return $response->withBody($newBody);
```